**I'm new to the Zoom Video SDK for Web. Does every feature have its own setup, or is there one order of calls I can learn?**

There is one order. The video-sdk skill of the partner-built Zoom plugin, in Anthropic's knowledge-work-plugins repository, says that all features of the Zoom Video SDK for Web follow a universal five-step pattern: create the client, initialize the SDK, join a session, get the media stream, then use features and listen for events.

```javascript
const client = ZoomVideo.createClient();                 // 1
await client.init(language, dependentAssets, options);   // 2
await client.join(topic, signature, userName, password); // 3
const stream = client.getMediaStream();                  // 4
await stream.startVideo();                               // 5
client.on('event', handler);
```

Step 4 must come only after the join. In step 5, `'event'` stands for the name of the event being handled. The skill's claim is that once you understand this pattern, you can implement any feature.